Weeks spent shadowing senior teammates is one way for someone joining a sales or marketing team to pick up how the company sounds. A Claude marketplace listing presents an alternative for hires who must produce content right away: generating on-brand material from the first day. The listing files this under "New Hire Onboarding", and the plugin it describes is Brand Voice.